Terraform, version control and provisioning scripts can all be applied to how Claude behaves in Slack: a team can manage Claude Tag with Terraform, track its configuration in a repository, or script the tools that a channel gets. Oversight needs lead to the same place, whether the goal is an audit of settings or keeping Claude on only in approved channels. All five needs point to the Claude Tag API, the Claude Enterprise-only beta for Claude Tag, where Claude replies in Slack threads when mentioned.